Two of the values that `client.join()` receives in Zoom Meeting SDK Web Component View, `signature` and `sdkKey`, come from the app's backend. To get them, the example in the Zoom plugin's `zoom-meeting-sdk-web` skill sends a POST request whose JSON body is `{ meetingNumber, role: 0 }`. A response that is not ok raises an error beginning `signature_fetch_failed:` and ending with the status. The sample endpoint receiving that request is `/api/signature`, and its values feed the join call:

```ts
await client.join({
  signature,
  sdkKey,
  meetingNumber,
  userName,
  password,
});
```